Automatic retries in the Anthropic C# SDK repeat a failed Claude API request without extra application code. By default, the SDK retries up to two times, which makes three attempts in all. Only certain errors qualify:

* Connection errors and timeouts
* 408 Request Timeout
* 409 Conflict
* 429 Too Many Requests
* 5xx server errors